The organization admin and billing roles on Claude Platform lock a member's workspace access for as long as the member holds them. Such a member cannot be removed from workspaces, and the member's workspace role cannot be changed. One exception exists: a billing member can be upgraded to the Workspace Admin role. For any other adjustment, the member's organization role has to be changed first.